**Q: My custom hillclimb adapter repeats the same long prompt in hundreds of transcripts. Should I dedupe it by writing a `strtab` into `state.json`?**

No. `strtab` never belongs in `state.json`. It exists only in the data embedded in `report.html`.

In that embed, `strtab` is a map from keys to strings (`{ [key]: string }`). A string of 1 KB or more that repeats across transcripts is stored there once, and each place that used it holds a reference of the form `"\u0001S:<key>"`. When the report loads, `hc-adapt.js` resolves those references back to the full text. Shorter strings and strings that don't repeat fall outside this rule. Have your adapter write the plain strings.